**How was Claude Opus 5 checked for safety? Looking for something I can actually read.**

*I'm writing an internal summary of the models our product calls, and `claude-opus-5` is one of them. I'd rather cite Anthropic directly than a blog post.*

Cite the system card. For Claude Opus 5, the system card is the document that records Anthropic's safety evaluations of the model along with its deployment decisions. It lives on anthropic.com rather than in the Claude Platform docs:

https://www.anthropic.com/claude-opus-5-system-card

Don't confuse it with the similarly named system prompt, which is the prompt Claude Opus 5 uses on claude.ai and the Claude apps and is published in the release notes. For your summary, it is also worth noting that Claude Opus 5 has the status Active (legacy), and that Anthropic suggests considering a migration to Claude Opus 5.6.